**Q: Once I connect Oak to Claude, every answer comes from Oak's material, right?**

No. Connecting the Oak National Academy connector makes Oak's material available to Claude, but the marketplace listing is explicit about the limit: "Claude can draw on Oak's content, but will not always do this." The material within reach is large. According to the listing, it amounts to thousands of expertly sequenced curricula and teaching resources, spread across 17 subjects and Key Stages 1 to 4 of England's national curriculum. A given reply may or may not make use of them, so you shouldn't assume that an answer reflects Oak's content simply because the connector is connected.